A recipe app's back end loops over its whole archive, calling Claude once per recipe to write a short blurb and tracking every call by hand. The developer would prefer to hand over the list in a single submission. The Message Batches API on Claude Platform does that: one batch carries a collection of individual message requests. In the Anthropic C# SDK, she awaits `client.Messages.Batches.Create` with a `BatchCreateParams` object, and its `Requests` property holds the individual requests.

```csharp
AnthropicClient client = new();

var batch = await client.Messages.Batches.Create(new BatchCreateParams
{
    Requests =
    [
        new()
        {
            CustomID = "recipe-1",
            Params = new()
            {
                Model = "claude-opus-5-6",
                MaxTokens = 1024,
                Messages = [new UserMessageParam { Content = "Write a blurb for lentil soup." }],
            },
        },
    ],
});
```

Each further recipe becomes another entry in `Requests`. The returned `batch` has an `ID` that she passes to `Retrieve` and `ResultsStreaming`.